Before any prompt is written, a business owner has to choose which tasks merit giving to AI at all. Claude Academy's AI Fluency for Small Businesses course calls that choice Delegation. At the other end of the work, the owner has to verify the finished result, attribute it and take ownership of it, and the course's name for those responsibilities is Diligence.